**`ingestWebhook` and Zoom URL validation**

`ingestWebhook`, the webhook ingress example in the Zoom plugin's distributed meeting reference (anthropics/knowledge-work-plugins), handles the `endpoint.url_validation` event before any signature check. It reads `plainToken` from the payload, computes `encryptedToken` as the hex HMAC-SHA256 of that token with the webhook secret, and replies with both values as JSON.

```ts
if (req.body.event === 'endpoint.url_validation') {
  const plainToken = req.body.payload?.plainToken;
  const encryptedToken = crypto.createHmac('sha256', secret).update(plainToken).digest('hex');
  return res.json({ plainToken, encryptedToken });
}
```